The "Leaderboard" chart in the Claude Code analytics dashboard stops at the top 10 users, but a custom report may need contribution data for everyone. A CSV file covering every user is available from that same chart through the "Export all users" button. This works on Claude for Teams and Claude for Enterprise plans where the public beta contribution metrics have been enabled.